**I tried calling `events.send` in the Python SDK with my prompt as a plain string. What structure does Claude Managed Agents document for this call?**

The prompt goes inside an event. In Claude Managed Agents (beta), `client.beta.sessions.events.send` takes the ID of an existing session as its first argument, followed by an `events` list. A task is a `user.message` event whose `content` is a list holding a `text` block:

```python
client.beta.sessions.events.send(
    session.id,
    events=[
        {
            "type": "user.message",
            "content": [
                {"type": "text", "text": "List the files in the working directory."}
            ],
        },
    ],
)
```

Note the two levels of lists: `events` holds the event, and `content` holds the block with your words. On Amazon Bedrock, most session samples need changes, so read the Bedrock guide for Claude Managed Agents first.